**A fifty-thousand-dollar scare**

A startup's operations lead opens a new internal dashboard and sees that an intern may spend "50000" a day on Claude. The developer had printed the raw value with a dollar sign in front of it.

The number came from List Effective Spend Limits (`GET /v1/organizations/spend_limits/effective`), a Claude API endpoint for Claude Enterprise organizations only, not Claude Console ones. In each row, `amount` is the effective limit written as a non-negative integer decimal string in the minor unit of `currency`, which means cents for USD.

```json
{ "amount": "50000", "currency": "USD", "period": "daily" }
```

This excerpt describes a $500 daily limit. The `currency` field is the ISO 4217 code of the organization's billing currency, and it is the unit for both `amount` and `period_to_date_spend`. The dashboard should read it before formatting either figure.